Five or six hours of daily triage fell to roughly 30 minutes in one workflow at the cybersecurity company Cyera, according to Anthropic's case study. It is an instance of the company's usual pattern with Claude, in which the repetitive first pass goes to an agent and nothing ships until a person has reviewed it. Here a scheduled task runs about every half hour, compares new questions with past answers and company knowledge bases, and leaves draft replies for the owner. The messages come from Cyera's internal Ask Claude channel.